The virtual desktops at a media company are meant for light office work, and the real development machines sit elsewhere on the network. The administrator wants developers to open Claude Desktop on their Windows virtual desktop while Claude Code's work happens on those remote machines.

For Code tab sessions, where each session is one conversation with Claude Code, he takes two steps: he turns off local sessions, and he distributes SSH connections. Sessions then run on the remote machines instead of on the virtual desktops.

SSH sessions don't need nested virtualization on a Windows virtual desktop (VDI). On non-persistent desktops he still persists `Claude-Data`, `Claude-3p`, and `Packages\Claude_pzs8sxrjxfjjc` under `%LOCALAPPDATA%`, because without them Desktop can't rejoin a task still running on a remote machine.